**I set the thinking option for Claude on Amazon Bedrock and the call succeeded. That means thinking is working, doesn't it?**

Success only proves the request was accepted. To see what thinking did, run these checks (on Claude Opus 5 and Claude Sonnet 5, set `display` to `summarized`, since they otherwise omit reasoning text):

1. **Confirm it engaged.** The response should hold both reasoning content and final text. A `redactedContent` field is the exception: thinking ran, but the text is encrypted.
2. **Read the reasoning.** It should work through your question rather than restate it.
3. **Compare two requests.** Send a quick factual question and a hard multi-step one. With adaptive thinking, where Claude allocates its own reasoning, the simple one usually returns quickly with little reasoning, and the hard one gets noticeably more.